A site reliability engineer named Tomasz needs certificates before he can start a container that carries his team's Claude Code traffic. He isn't sure where to generate the private keys, or what to do with the copies left behind.

For the self-hosted Agent Proxy (public beta) in a Kubernetes pod, Tomasz makes the proxy's certificate authorities (CAs) and its listener certificate the way the VM setup steps do, on a machine he trusts. He runs the proxy's CA script as himself, with two variables changed:

- `DEST` points to a new folder in his home directory.
- `OWNER` is his own account.

The private keys on his machine are temporary. Once they're stored in their Kubernetes Secret, he deletes the local private keys. No key goes into a Secret until he has confirmed that nothing besides the cluster's own controllers and administrators can read the proxy's secrets or change the proxy.